**How can I tell ahead of time whether a Claude model lets me switch thinking off?**

*I'd rather not find out from a failed request in production.*

Ask the Models API first. Each model's `capabilities.thinking.types` field tells you which thinking types it supports. Thinking is the reasoning Claude does before it answers, and the two values of `thinking.type` that turn it off on the Messages API are `disabled` and `between_tools`. A model accepts one of them or neither.

Look at the `supported` flag for the value you plan to send. When that flag is `false`, a request that uses the value returns a 400 error, so do the lookup before you send the request and choose your setting from the result.